**The folder choice that seems to be ignored**

Fatima administers a university compute server. A graduate student who connects from Claude Desktop over SSH says he picked a new folder for his sessions' working copies, yet they keep appearing somewhere else.

He is using `worktree.location`, which sets where Desktop SSH sessions create git worktrees and needs Claude Desktop v1.44121.0 or later. Fatima can check four things:

1. **File.** The key has user scope and belongs in `~/.claude/settings.json` on the remote machine.
2. **Value.** It must be an absolute path or start with `~/`.
3. **Connection.** A **Worktree folder** set on the SSH connection in Desktop takes precedence over the key.
4. **Organization.** If the organization restricts which folders sessions may use, Desktop keeps worktrees inside the project.

A valid entry looks like this:

```json
{
  "worktree": {
    "location": "~/worktrees"
  }
}
```

Only the desktop app reads this key, so Claude Code's `--worktree` flag ignores it.